Getting Claude to reason through a problem before answering can be done in two ways: by writing a request for step-by-step reasoning into the prompt, known as manual chain of thought (CoT) prompting, or by using a feature that automates structured reasoning. Anthropic's November 10, 2025 article "Best practices for prompt engineering for 2026" generally prefers the automated route wherever it is offered, while adding that complex tasks can still gain from explicit CoT alongside it, since the two complement each other. That automated feature is called extended thinking.